**Q: We run contractor pay through Square Payroll, so connecting Square should fill in my 1099-NEC list, shouldn't it?**

It won't. According to the tax-season-organizer skill in Anthropic's Small Business plugin, Square contributes nothing to the 1099-NEC list, the list of contractors the skill prepares in year-end mode. The Square connector exposes no payments to external parties. Square's payouts go to the business's own bank, and contractor pay lives in Square Payroll, which the connector does not reach.

The skill has Claude state this by name in the Sources section of its output, so Square is not left out silently.